**Briefing: status and direction of the IRC's Claude health dashboards**

**Subject.** The International Rescue Committee (IRC) used Claude Enterprise to create offline dashboards for health facility data. Staff load aggregate Excel figures into a single HTML file locally, with no connectivity or coding required. This briefing draws on Anthropic's customer story about the IRC.

**Duration.** The pilot in Burkina Faso took about six months to go from onboarding to active use.

**Planning capability gained.** The dashboard supports multi-month trend analysis, that is, following an indicator across several months. The customer story says that this lets the Burkina Faso health team anticipate surges, of the kind seen in the February 2026 spike in respiratory infections, and plan its staffing, supplies and outreach to match.

**Demand from other programs.** Interest had moved beyond health: the IRC's nutrition team and its economic recovery team had asked for the same visualization approach.

**Geographic plans.** Deployment to other countries in West and Central Africa was being planned by the regional measurement advisor. It was reported as a plan, not as a completed rollout.

**Governance focus.** Banny Attiey, an IRC Measurement Advisor, serves as the local measurement focal point in Burkina Faso and updates the dashboard in natural language as facility teams request changes. Attiey said the IRC had given a lot of thought to the best approaches and options for adopting and integrating artificial intelligence into its workplace, and then described a shift in attention: "Now that adoption seems to be moving so quickly, we're focusing on how to better guide its use and ensure its security, reliability, and integrity."